A bakery owner preparing for a meeting with his lender wants pictures of several things: monthly revenue, three shops compared on sales and costs, and how spending divides among categories. He asks whether one tool can draw all of these.

The Claude Financial Data Analyst, a quickstart app in Anthropic's claude-quickstarts repository, lets Claude generate six chart types based on the context and the data analyzed:

- Line charts for time series data and trends
- Bar charts for single metric comparisons
- Multi-bar charts for comparing multiple metrics
- Area charts for volume or quantity over time
- Stacked area charts for component breakdowns
- Pie charts for distribution analysis

His needs map onto that list. Monthly revenue is a time series, which fits a line chart. Sales and costs across shops are multiple metrics, which fits a multi-bar chart. The split of spending is a distribution, the purpose of a pie chart.